Sofia drafts long task descriptions in her own text editor and normally gets there from Claude Code with Ctrl+X followed by Ctrl+E. In the view opened by `claude agents`, that sequence never opens the editor from the dispatch input.

The cause is that bindings fire on single keystrokes in agent view. A chord, meaning a sequence of keystrokes such as Ctrl+X Ctrl+E, doesn't open the editor there, even though it is bound to `chat:externalEditor`. Pressing Ctrl+G, the default that agent view follows, does.

The shortcut is not an action of the `Agents` context. Agent view follows the `Chat` context's `chat:externalEditor` binding, so a custom key belongs in a `Chat` block of `~/.claude/keybindings.json` and must be a single keystroke to work in agent view:

```json
{
  "bindings": [
    {
      "context": "Chat",
      "bindings": { "ctrl+e": "chat:externalEditor" }
    }
  ]
}
```